**Drafting the AWS policy for self-hosted Claude Managed Agents on Bedrock. Which actions, and on which resources?**

The identity that the server signs with needs four actions, in two groups:

| Actions | Resource |
| --- | --- |
| `bedrock:InvokeModel`, `bedrock:InvokeModelWithResponseStream` | The models and inference profiles that you use |
| `bedrock:ListFoundationModels`, `bedrock:ListInferenceProfiles` | `*` |

The second group exists because the server reads Amazon Bedrock's model lists, which lets agents use a model that is newer than the server's release. If you want the server to skip reading those lists, set `inference.list_models` to `false`. When you scope the first group, remember that the server puts `us.anthropic.` before each model ID by default, which names a cross-region inference profile.